An audit of access and permissions in Google Display & Video 360 (DV360) can look at account access, user roles, advertiser IDs, report permissions and approval boundaries. The Claude marketplace plugin Display & Video 360 Skills - Automations.app includes a skill that, by its listing, audits those five items. That skill is called `dv360-account-access`.